**Questions and answers about plain-JSON schemas in Claude structured outputs**

*What does the feature do?*
With structured outputs, a developer includes a JSON schema in a request to Claude, and the response follows that schema. The schema describes the fields and types that the reply must have. The feature is stable.

*When is a raw schema the right form?*
A raw schema is one written as ordinary JSON instead of being derived from a type in a programming language. It fits three cases: the schema is stored in a file, it is taken from an OpenAPI spec, or code assembles it while the program runs. In all three, the schema already exists as data, so it is sent as data.

*Does it work outside the Claude API?*
Yes. Raw-schema structured outputs have stable status on Microsoft Foundry, Claude Platform on AWS, Amazon Bedrock (the bedrock-runtime variant included) and Claude Models on Google Cloud, whether Anthropic managed or Google managed, in addition to the Claude API.

*Is anything from the request kept?*
One thing is kept: the JSON schema, which is cached for up to 24 hours since it was last used. Prompts and Claude's outputs are not stored. The zero data retention (ZDR) eligibility of the feature is listed as qualified, and restrictions apply to Covered Models.

*Does that retention rule cover anything else?*
It also covers strict tool use, which is turned on by setting `strict: true` on a tool. Strict tool use runs through the same grammar pipeline as structured outputs, so the same terms hold for it.